**Q: I just started a dream through the Claude API and I have its ID. How do I find out whether it's finished, where the result went, and how many tokens it has used?**

One request covers all three questions. In the beta Dreams API, you get a single dream by its ID:

```
GET /v1/dreams/{dream_id}
```

This lets you check the dream's status, its output memory store, and its token usage. A dream is an asynchronous job that uses past sessions to produce a reorganized version of a memory store, so this is the endpoint to poll after you create one with `POST /v1/dreams`. Replace `{dream_id}` with the ID of the dream you want to inspect.